Bad news, objection handling and customer success need an empathetic, supportive manner, labeled Warm in Tribe AI's Brand Voice plugin. Legal language, policy docs and sensitive topics take a measured, deliberate Low setting. Discovery content, follow-ups and case studies run at a steady Medium pace, while product launches, cold outreach hooks and social media use High, with active verbs and short sentences. Together the four levels form the energy dimension of the plugin's tone model.